List Workspaces on Claude Platform on AWS uses the regional host `aws-external-anthropic.$AWS_REGION.api.aws` and AWS SigV4 request signing. The curl call passes the access key ID and secret through `--user`, the session token in `x-amz-security-token`, and a Workspace ID in the `anthropic-workspace-id` header.

```bash
curl https://aws-external-anthropic.$AWS_REGION.api.aws/v1/organizations/workspaces \
    -H 'anthropic-version: 2026-10-21' \
    --aws-sigv4 "aws:amz:$AWS_REGION:aws-external-anthropic" \
    --user "$AWS_ACCESS_KEY_ID:$AWS_SECRET_ACCESS_KEY" \
    -H "x-amz-security-token: $AWS_SESSION_TOKEN" \
    -H "anthropic-workspace-id: $ANTHROPIC_AWS_WORKSPACE_ID"
```